**Timeline: one claude.ai prompt under Inference hooks and the Compliance API**

Following a single message shows where each of these two Claude Enterprise features does its work. In this example, the organization enforces a model allowlist through its AI security server, the HTTPS service that returns Inference hooks verdicts.

**Submission.** A member types a prompt in claude.ai and sends it. The request leaves the client and arrives at Anthropic's servers.

**Before inference.** Inference hooks act here, inline. With **Check prompts and tool calls** on (the default), a `prompt` event fires. Anthropic initiates the contact, sending the conversation transcript to the AI security server in an HTTPS `POST`, and waits up to the configured verdict timeout, which is 5 seconds by default.

**Verdict.** The server applies the allowlist rule. An `allow` lets inference proceed normally. A `deny` rejects the request, so the model never receives it, and the member sees a blocked-by-policy message made of the server's `deny_reason` followed by the administrators' standing message.

**Later.** The Compliance API covers this part of the timeline. A team reviewing past use retrieves records for audit and export: chats and session transcripts, files and projects, activity, and users. Retrieval at this stage cannot prevent a request that has already run, so a team that needs real-time blocking needs the hook.

The moment at which a requirement applies decides the feature. "This prompt must not reach the model" points to Inference hooks, and "show what occurred last week" points to the Compliance API. One case crosses over: a server that archives each transcript as it arrives and always returns `allow` is a push-based alternative to polling the Compliance API.